**"Laboratory Values for Inclusion": hepatic and coagulation rows**

"Laboratory Values for Inclusion" is the organ function table that the clinical-trial-protocol skill, in Anthropic's anthropics/healthcare repository, has Claude generate for complex inclusion requirements. For the liver it lists total bilirubin ≤1.5 × ULN (upper limit of normal) and the enzymes AST/ALT ≤2.5 × ULN, or ≤5 × ULN if the participant has liver metastases. For coagulation it lists INR ≤1.5 and aPTT ≤1.5 × ULN. Other organ-specific parameters are added as relevant.